Zoom Rivet ties the choice of auth model to the module in use. According to the rivet-sdk skill of the partner-built Zoom plugin, the Chatbot module uses Client Credentials. Team Chat, Meetings, Phone, Accounts and Users use either User OAuth or S2S (server-to-server) OAuth. The Video SDK module uses JWT auth for the Video SDK API. Picking the auth model is the second step of the Rivet lifecycle, right after selecting modules.